A retried request that adds the same credential or the same domain entry to a Claude Tag Bundle can't produce two copies. The beta Claude Tag API, open to Claude Enterprise organizations only, leaves the existing item in place and responds with `409`. The error names what was repeated: a credential gives `credential_already_exists`, while a domain entry gives `domain_already_exists`.